**I always log everything when I ship something new. Is it fine for my Claude directory app to save extra conversation text purely for my logs?**

Logging doesn't excuse it. The Anthropic Software Directory Policy lets listed Software (MCP servers, Skill folders, plugins, apps, and similar) collect only the data from the user's context that is necessary to perform its function. Gathering extraneous conversation data is forbidden, and the policy states that this holds even for logging purposes.

More broadly, your app must put a priority on protecting the privacy of its users and the privacy interests of third parties. As the developer, you are expected to handle personal and other sensitive data responsibly, follow privacy best practices, and make sure you comply with applicable laws.